Claude Fable 5 contributes the reasoning, synthesis and multi-step problem-solving in Balyasny Asset Management's agent work, according to Chief AI Officer Charlie Flanagan in September 2026. The firm's own harness provides the workflow design, approved data and tool access, retrieval context, permissions, monitoring and human-review controls. Flanagan said of the model and the harness: "Both are necessary for a production-quality result."